The consolidation pattern is the way to recover after a Claude Managed Agents stream connection drops. The client reopens the SSE stream, fetches the session's event history with `GET /v1/sessions/{id}/events`, and dedupes the two by event ID. The history fetch returns any buffered events, such as completed `agent.message` events, that were emitted during the gap. It does not bring back live preview deltas: `event_delta` events missed while disconnected cannot be re-requested.